`fallbacks` is the server-side Claude API parameter for refusal fallbacks, which name another model to use when a request is refused. The feature is in beta and is opt-in, so a refused request sent without fallbacks simply stops. New code for Claude Fable 5.2 (`claude-fable-5-2`) should include the parameter by default, as this Ruby SDK call does.

```ruby
client.beta.messages.create(
  model: :"claude-fable-5-2",
  max_tokens: 16000,
  messages: [{ role: "user", content: "Summarize the key points" }],
  fallbacks: [{model: "claude-opus-4-8"}],
  betas: ["server-side-fallback-2026-07-01"]
)
```